**Anthropic's compliance credentials for commercial products**

Anthropic maintains four compliance credentials for its commercial products, a group that includes Claude for Work and the Anthropic API. They are a HIPAA-ready configuration (with a BAA available), ISO 27001:2022, ISO/IEC 42001:2023, and SOC 2 Type I & Type II. Anthropic presents them as part of its commitment to the safety and security of its users' information.

Two of the four have similar-looking names, and they are told apart by subject. ISO 27001:2022 covers Information Security Management. ISO/IEC 42001:2023 covers AI Management Systems. The written forms differ as well: the information security credential is listed with the prefix "ISO" and ends in 2022, while the AI management credential is listed with the prefix "ISO/IEC" and ends in 2023.

Scope is part of the statement. The list of certifications in the Claude Help Center is about commercial products such as Claude for Work and the Anthropic API. Consumer products such as Claude Free, Pro and Max are covered separately. That separate treatment extends to Claude Code when it is used by an account on one of those consumer plans, so a person who runs Claude Code from a Max account falls on the consumer side. A sentence that quotes the four credentials is therefore accurate when it also names the commercial products they are listed for.